**Worked example: handing off a supplier-caused flag**

Chain 5 of the Claude for Manufacturing plugin includes a handoff in which the `root-cause-capa` skill emits a supplier-caused flag and the `supplier-quote-request` skill consumes it. The shape of that payload is fixed by the contract file `supplier-caused-flag.md`. Walking through what the receiving skill must be able to learn shows three of the plugin's shared contract rules at work.

*Is this determination approved or still a draft?* Where a chain gates before a handoff, the contract carries who approved it and when. Approval state is part of the payload, so `supplier-quote-request` should be able to separate an approved determination from a draft one without inferring the answer from context. The plugin's contracts README singles out this flag as the case where the rule matters most, because the determination is commercially significant.

*Which plant does it belong to?* The flag, like every contract payload in the plugin, carries its site. Capability, vocabulary and shift boundaries are scoped to a site. If the site were lost along the way, the flag could be interpreted against another plant's configuration, which is the exact failure that `skills/onboarding/reference/config-profile.md` is structured to prevent.

*Which inputs were read, and which were inferred?* As the consumer, `supplier-quote-request` is entitled to know, since it has to report that distinction in its own output. Anything that `root-cause-capa` worked out rather than read therefore arrives marked with its origin.